A small studio building a training simulator for warehouse staff wants instructors to join by video from inside the 3D scene. Tomás, the lead developer, is ready to drop Zoom's package into the project and start wiring it up, and he asks what should come first.

The Unreal versioning reference in the partner-built Zoom plugin for Claude puts one check ahead of that work: validate Unreal Engine version compatibility before integrating the Zoom Meeting SDK. The order is the point of the advice, since the check comes before integration starts.

The same reference ties the package it observed to a specific engine release. It recorded `v6.1.5.43366` alongside Unreal Engine `v5.4.3`. Tomás therefore looks up which engine version his simulator runs on, confirms that the Zoom package he holds is compatible with it, and only then begins the integration.